**Q: I assume the Zoom plugin's Windows sample gives up eventually if the auth callback never arrives, rather than hanging forever. True?**

True. The `WaitForAuthentication` function in the Windows SDK example from the Zoom plugin for Claude (Anthropic's knowledge-work-plugins repository) has a default timeout of 30 seconds:

```cpp
bool WaitForAuthentication(int timeoutSeconds = 30)
```

It loops until the `g_authenticated` flag is set, or until the `g_exit` flag is. Each iteration pumps Windows messages so that SDK callbacks are processed, then compares the elapsed time with `timeoutSeconds`, printing a timeout error and returning false once the limit is reached. Otherwise it sleeps for 100 milliseconds to avoid CPU spinning:

```cpp
std::this_thread::sleep_for(std::chrono::milliseconds(100));
```